**Q: How do I tell who sent each message in an exported Claude chat? I was going to filter on "human".**

Filter on `"user"`. The Get chat messages endpoint of Anthropic's Compliance API (`GET /v1/compliance/apps/chats/{claude_chat_id}/messages`) returns a `chat_messages` array, and each message in it has a `role` field that identifies the sender. The field takes exactly two values, `"user"` and `"assistant"`, so a check for `"human"` matches nothing. In Python, with the parsed JSON response in `chat`:

```python
from_user = [m for m in chat["chat_messages"] if m["role"] == "user"]
from_assistant = [m for m in chat["chat_messages"] if m["role"] == "assistant"]
```

Tool calls and tool results are not roles. They appear as `tool_use` and `tool_result` blocks inside a message's `content`.